`content_block_stop`, the event that normally closes a content block in a Claude Messages API stream, isn't guaranteed for a `tool_use` block. Such a block can stay open, and no block follows an open one. The timing of the arguments varies too: the input of a strict tool call might arrive all at once at the end of the call. An application should run tool calls from a stream only when the stop reason is `tool_use`.